**One change, visible everywhere**

When a Slack channel member asks Claude in the channel to stop its unprompted replies, the result also shows on the channel's Configure page and in Claude Tag admin settings, because all three routes edit a single setting. The Configure page opens from the **Configure** link in the footer of any Claude reply there, and a change needs a click on **Save**. Owners and Claude Tag admins use **Organization settings > Claude Tag**, pick the channel under **Channels**, and open **General**. On both pages, the control to switch is **Respond automatically**.